Spring.new, a platform that builds business applications from natural language prompts, was influenced by infrastructure performance when it chose Claude on Google Cloud's Vertex AI, according to Anthropic's customer story. Samuel Stankiewicz, the company's CTO, said that "Vertex AI improves every day in terms of tokens per second." Performance and scalability was one of three reasons given for the selection.